A team lead at a logistics company has a rule that certain steps must happen every time code changes, and she asks which part of Claude Code suits work that cannot be skipped now and then.

Hooks are the fit. The hooks-patterns reference of the claude-automation-recommender skill, part of the claude-code-setup plugin in anthropics/claude-plugins-official, says that hooks automatically run commands in response to Claude Code events. It describes them as "ideal for enforcement and automation that should happen consistently."

The reference's own patterns show both uses. Blocking edits to `.env` files is enforcement, and running a formatter on each Edit/Write is automation. Hook configurations go in `.claude/settings.json`, and the reference recommends creating the `.claude/` directory if it doesn't exist. To get suggestions matched to her codebase, she can ask Claude to "recommend automations for this project."